**Having many skills without loading them all**

An agent can have a large set of Agent Skills available and still avoid reading every skill's instructions when a session begins. It first learns each skill's name and description (discovery), pulls in the complete `SKILL.md` body once a request matches a skill's description (activation), and then acts on the loaded instructions (execution). A dice-rolling skill's full text, for instance, enters context when someone asks to roll dice. The term for this three-stage process is progressive disclosure.